Coverage of work done on a user's machine has two gaps worth knowing before building on Anthropic's Compliance API. Activity that stays on the device and is never sent to Anthropic, such as a local file Claude did not read, is unavailable. In the second gap the whole local session is unavailable, not just part of its activity, and this happens when zero data retention is in effect for that session.